**A scheduled Zoom meeting with a waiting room and cloud recording**

A waiting room switched on, joining before the host switched off and automatic recording set to the cloud: these are the settings that the partner-built Zoom plugin's `MeetingManager` example class gives the meetings it schedules. In code they are `waiting_room: true`, `join_before_host: false` and `auto_recording: 'cloud'`, applied to a meeting of `type: 2` (scheduled). The caller supplies a topic and start time, and may omit the duration, which then falls back to 60. The method is `createScheduledMeeting`:

```javascript
const meeting = await manager.createScheduledMeeting(
  'Team Standup',
  '2025-03-15T10:00:00Z',
  30
);
```